Claude for Excel is an add-in for Pro, Max, Team, and Enterprise plans that answers questions about workbooks, adjusts assumptions, debugs errors, and builds models. Among its current limitations, it is not recommended for final client deliverables without human review. It is also not recommended for audit-critical calculations without verification. In both cases a check on the output is the condition for using it.